**On-demand compaction versus context editing**

On-demand compaction shortens a Claude API conversation by having the API write the summary. On models with preserved thinking, such as Claude Sonnet 5.5, it keeps recent turns together with their thinking, provided its conditions for kept thinking are met. It returns a compaction block, which you place first in `messages`, and you remove the messages that the block summarizes. Context editing serves a different need: use it when the aim is to clear old tool results.